Every morning Devon, a backend developer, opens Claude Desktop and finds the team's build server absent from the environment picker, while another company-provided server is listed. A little later the build server shows up. His laptop recently moved from a managed profile to an organization that uses the Enterprise Admin Console.

Named connections in the picker come from the `sshConfigs` key. After a device moves to a console organization, the connections that apply are the console's together with those in Claude Code's managed settings on the device. At a launch, the console's connections are missing until the app downloads the console's configuration, which explains the late arrival.

Connections defined in the old profile or its bootstrap server stop applying after the move, even where the console leaves `sshConfigs` unset. If a server never appears, Devon's administrator needs to add it to `sshConfigs` in the console.